**Q: Our activity feed shows "connector_scope_not_granted". I assumed the MCP vendor's authorization server turned us down. Should I contact them?**

The refusal did not come out of a token exchange. On the Compliance API's `mcp_server_managed_auth_token_exchanged` activity, which reports attempts to get an MCP server access token through enterprise managed authorization (auto-connect), the `error_type` "connector_scope_not_granted" is a refusal made before any exchange was attempted. It means your organization's role configuration grants no scopes on this connector, so the role configuration is the place to look.

Requests refused before an exchange are normally not reported by this activity. This value is one of two exceptions, along with "identity_assertion_refused". A rejection by the authorization server has its own value, "authorization_server_rejected".